**Is there a "run now" button, API-wise, for a Claude Managed Agents scheduled deployment?**

Yes, the `run` endpoint does that. A scheduled deployment (in beta) normally starts agent sessions on a cron schedule, but calling `run` creates a session immediately, outside that schedule. In the Python SDK:

```python
run = client.beta.deployments.run(deployment.id)
```

The call also writes a deployment run, the record that each trigger attempt produces. That record has `trigger_context.type` set to `"manual"`, while a run that the cron schedule fired shows `"schedule"`, so the two are easy to tell apart in the history. Use it to check that a deployment works before you commit to the schedule.